Your application can look fine for as long as a day while nothing reaches your bucket. In the Enterprise Frontier Safeguards (EFS) beta, a workspace with customer-owned Amazon S3 storage goes on handling requests for up to 24 hours while Anthropic's writes are failing. In that time, the Sealed Safety Data meant for the bucket is only retried, for a limited period, and it isn't rerouted to Anthropic-managed storage. The stretch of continued service that can hide the failure is called the grace period.